Preserved thinking has a single state on the Claude models that support it: always on. That is true for the Messages API and equally for Managed Agents, on the platforms where each is listed. The feature determines which thinking blocks, the reasoning that your code returns from earlier turns, the model can use. On a model such as Claude Haiku 5.5, usable blocks stay in context and are billed as input, so send assistant turns back exactly as the API returned them.